A finance partner opens the assessment of a legacy claims system, finds a size figure, and asks how many months and dollars it translates to.

It translates to neither. The `ASSESSMENT.md` written under the code-modernization plugin's `modernize-assess` command has a Relative Scale section, which gives the index and KSLOC (thousands of source lines of code) for ranking the system against other systems. The index is a COCOMO figure, taken from the `scc` tool or computed as `2.94 × KSLOC^1.10`.

The command requires this section to state plainly that it is not a timeline or a cost, and to print no person-months, schedule, cost or date. Its reasoning is that COCOMO assumes human-team productivity, and that human-team timelines and budgets are invalid for agentic modernization. The finance partner can use the number to rank the claims system against its neighbors, and for nothing on a calendar or budget line.